The `claude-pr-steward-watching` label marks a GitHub pull request that PR Steward, the Claude Code agent that pushes fixes to pull requests you open, is watching. Removing the label stops PR Steward on that one pull request. A comment has the same effect:

```text
@claude stop
```

Either action applies to the single pull request where you take it.